The Zoom REST API has four prerequisites, according to the `build-zoom-rest-api-app` skill in the partner-built Zoom plugin (anthropics/knowledge-work-plugins). The first is a Zoom account; the Free tier has API access with lower rate limits. The second is an app registered on the Zoom App Marketplace. The third is OAuth credentials, either Server-to-Server OAuth or User OAuth. The fourth is the appropriate scopes for the endpoints being called.